**Q: Two headaches with my CITE-seq run in totalVI: the antibody signal looks noisy, and my batches still separate. Any idea what's behind each?**

The troubleshooting table in the totalVI reference of the scvi-tools skill (Anthropic's Bio-Research plugin) covers both. It attributes noisy protein signal to background that has not been removed, and its fix is to use `get_normalized_expression` with denoising. It attributes persistent batch effects to a missing `batch_key`, and its fix is to make sure `batch_key` is specified. In code, the batch key goes into setup and the denoised protein comes from the trained model:

```python
scvi.model.TOTALVI.setup_anndata(
    adata,
    layer="counts",
    protein_expression_obsm_key="protein_expression",
    batch_key="batch"
)

# after training
rna_norm, protein_denoised = model.get_normalized_expression(return_mean=True)
```